**What exactly is "Avg $/run" in the Claude Code Review analytics, and can I budget from it?**

**Avg $/run**, in the **Repository breakdown** table at claude.ai/analytics/code-review, is the estimated average cost of the reviews Claude posted in a repository, before credits. You can turn it into a monthly estimate:

```text
monthly estimate = Avg $/run × pull requests opened per month
After every push: multiply again by typical pushes per pull request
```

The second line applies when the repository's **Review runs** setting is **After every push**. The average isn't fixed: it shifts with the size of the repository's pull requests and with the review level you pick. Analytics cost figures can differ from your invoice, so the Anthropic bill is the accurate record of spend.